# Troubleshooting: two "Ask your admin" cards in Claude Desktop SSH remote sessions

**Applies to:** devices with `sshHostProgramsPreinstalled` turned on, where an administrator preinstalls Claude's programs on the SSH host. Those programs are Claude Code and the SSH helper, which is also called the remote server.

## `Ask your admin to set up Claude on <host>`

**Meaning.** Something is absent. The host has no Claude Code, has no SSH helper, or `doesn’t have the version of Claude this app needs`.

**Fix.**

1. Ask the user to select **View details**, then **Copy details**, and send you the text. It lists the missing versions. The Claude Code entry can be a range, and every version inside the range is acceptable.
2. If the copied text names no versions, ask for `ssh.log` from the device's logs directory. That log names each missing file.
3. Install the missing versions on the host.
4. Confirm that the SSH user can enter every parent folder.

## `Ask your admin to check Claude’s installation on <host>`

**Meaning.** The programs are present, but the card reports `Claude is installed on this host but didn’t pass its startup check.`

**Fix.** Open `ssh.log` in the device's logs directory and find the path and the reason. Then run the **Check the result** commands from the install steps as the SSH user.

**Causes include:**

- A file, or one of its parent folders, fails the conditions for the installed files.
- The SSH user can't run the file.
- The build targets another processor or another C library.
- An application allowlist on the host doesn't trust the file yet.
- The version that Claude Code reports differs from the name of its file.